**Stream Session Thread Events on Claude Platform on AWS**

Stream Session Thread Events, the beta Managed Agents endpoint that streams one thread's events, is reached on Claude Platform on AWS at a regional `aws-external-anthropic` host. The request authenticates with AWS SigV4 signing and carries a session token and a workspace ID as headers:

```bash
curl https://aws-external-anthropic.$AWS_REGION.api.aws/v1/sessions/$SESSION_ID/threads/$THREAD_ID/stream \
    -H 'anthropic-version: 2026-10-21' \
    -H 'anthropic-beta: managed-agents-2026-04-01' \
    --aws-sigv4 "aws:amz:$AWS_REGION:aws-external-anthropic" \
    --user "$AWS_ACCESS_KEY_ID:$AWS_SECRET_ACCESS_KEY" \
    -H "x-amz-security-token: $AWS_SESSION_TOKEN" \
    -H "anthropic-workspace-id: $ANTHROPIC_AWS_WORKSPACE_ID"
```